Two colleagues at a photo-sharing startup are eyeing the same tutorial. Omar needs to detect violent images. Ingrid needs to sort one export of old comments into categories, a single time.

The tutorial is the Claude Cookbook guide "Content policy enforcement with Claude", in which Claude compiles a written policy into JSON rules and a model-free engine issues verdicts. It is a poor fit for both jobs. Omar's task is single-category detection with an industry-standard taxonomy, like CSAM or violence, and dedicated classifiers are the right choice there. Ingrid's task is one-off classification with no policy changes expected, so a plain classification prompt is simpler. The compiled-rules pattern fits a policy that is your own, changes often and produces verdicts that must be explained to submitters or auditors.